**Q: How is traffic protected between my browser and the local session in Claude Code Remote Control? Is it a single long-lived token?**

It isn't one long-lived token. The Remote Control connection, which links claude.ai/code or the Claude mobile app to a Claude Code session on your machine, uses multiple short-lived credentials. Each is scoped to a single purpose, and each expires independently of the others.

For transport, messages travel through the Anthropic API over TLS, which is the same transport security that any Claude Code session uses. On your side, the local session makes outbound HTTPS requests only and never opens inbound ports on your computer.